**Guarding against a mistaken output path**

So that a wrong path cannot leave some unrelated directory fenced with a `.gitignore`, the Claude Security plugin for Claude Code restricts where its patch products may land. The target has to be a directory named `patches/`, and it has to sit within a report folder named in the form `CLAUDE-SECURITY-<timestamp>`. Any other location is refused by the rendering script, `patch_artifacts.py`.